After copying addresses out of several chat messages, a payments startup's controller worries that some were cut short. Before loading them into Tres Finance, she wants to know what a well-formed address looks like on each of her six networks.

The tres-wallets-upload skill in the TRES Finance plugin for Claude Code has Claude check prefix and length for on-chain wallets. A STELLAR address starts with `G` and is 56 characters. A RIPPLE address starts with `r` and is 25–34 characters. CARDANO addresses start with `addr1` and must be longer than 50 characters. NEAR allows two forms: a name ending in `.near` or a 64-character hex string. TON addresses start with `EQ` or `UQ` and are 48 characters. ALGORAND addresses are 58 characters of uppercase Base32.

A 55-character STELLAR address, for example, fails the rule and appears as an error on its row.